`[DOWNLOAD_BLOCKED]` and `[DOWNLOAD_GOT_WEB_PAGE]` are download errors that can stop setup of a Claude Desktop SSH remote session. `[DOWNLOAD_BLOCKED]` means that a proxy, a firewall, or the download server refused the download, for example with HTTP `403` or `407` or a certificate error. `[DOWNLOAD_GOT_WEB_PAGE]` means that a web page came back in place of the download, such as the network's sign-in page or a proxy's block page.